**When my customer covers a request through Linked billing, are they charged at my organization's pricing?**

They're charged at their own rates, not yours. Under Linked billing (in beta on the Claude API), your back end marks which requests the customer pays for, and Anthropic bills those requests to the customer's Claude organization. They aren't billed to your organization. If Acme has linked its organization to your app, the requests you mark as Acme's are priced at Acme's rates.

The rules for how customers are charged are in the Linked Billing Beta Terms at https://www.anthropic.com/legal/linked-billing-terms.